**Stating the workspace, version and body format on Claude Platform on AWS**

Apart from its AWS credentials, a sample Messages API call (beta Create a Message) on Claude Platform on AWS states three things through headers. The body format is declared with `Content-Type: application/json`. The API version is given as `anthropic-version: 2026-10-21`. The workspace is identified in a header and not in the URL: its ID comes from the shell variable `$ANTHROPIC_AWS_WORKSPACE_ID`, and the header that carries it is `anthropic-workspace-id`.